**What happens first when the Resume Generator demo runs?**

*My guess is that the Claude Agent SDK resume demo writes straight from whatever the model already remembers about someone. Does it?*

It begins with research instead. The first step of the Resume Generator demo, found in the anthropics/claude-agent-sdk-demos repository, is to use `WebSearch`, its web search capability, to look into the professional background of the person you named on the command line. That search covers places such as LinkedIn, company pages, news and GitHub. Document creation comes later in the sequence: after gathering details on the person's role, experience, education and skills, the demo generates a JavaScript file that uses the `docx` library and executes it to produce the `.docx` resume.